A podcast transcription product on Amazon Bedrock splits its work in two. One service calls Claude, and a separate worker with different credentials resends refused requests to another model. The developer wants the worker to pass along the token that makes the retry cheaper.

That token is the `fallback_credit_token` from fallback credit, a beta Messages API feature (header `fallback-credit-2026-07-01`) that avoids paying to cache a conversation twice. On Amazon Bedrock, including bedrock-runtime, and on Claude Models on Google Cloud (Google managed), there are no workspaces. The token is bound to your caller identity on those platforms.

For this design, the retry should go out under the same caller identity that received the refusal. Either move the retry into the first service or have the worker call under that identity. A token that fails returns a 400 error by default.